User profile IDs are a prerequisite for offering zero data retention (ZDR) to end customers, the customers of a company building on Claude. The company sends a user profile ID on requests for the end customers it offers ZDR to. To get there, it creates user profiles, attributes requests to them and then checks its traffic. On a cloud platform, it also checks what to link first. A user profile doesn't confer eligibility: on the models the terms cover, ZDR is offered only to eligible business customers.